**Generic answers for beekeepers who expect an expert**

Members of a beekeeping cooperative use a chat assistant built on `claude-opus-5-5`. The cooperative has its own inspection routine, regional notes on flowering seasons and hard-won habits for splitting hives, and the developer wants the assistant to work from that material.

This is the job of Agent Skills. A Skill is a reusable, filesystem-based resource that gives Claude domain-specific expertise in the form of workflows, context and best practices. The inspection routine is a workflow, the seasonal notes are context, and the hive-splitting habits are best practices. Written into files in a Skill directory, they turn a general-purpose agent into a specialist. The developer builds it as a custom Skill, which can be created in Claude Code, uploaded through the Skills API or added in claude.ai settings, and it can be reused from then on.